A programming instructor named Tomás is preparing a lesson on how open-source projects reuse one another's code. He wants a real example with a named author, a version number and a license that students can read for themselves.

The Anthropic SDK for Python offers one. It carries a vendored copy of httpx-aiohttp, meaning the library's code is copied into the SDK's source tree, under `src/anthropic/_vendor/httpx_aiohttp/`. The details Tomás can put on his slide are these:

- Library: httpx-aiohttp, at github.com/karpetrosyan/httpx-aiohttp
- Version: 0.2.0
- Copyright: © 2025, Karen Petrosyan
- License: BSD-3-Clause

Students who want the full license text will find it in the `LICENSE` file inside that vendored directory. It is a separate file from the `LICENSE` at the top of the repository, which covers the SDK itself under the Apache License, Version 2.0.